**Before I add Ory's plugin to Claude Code, I want to know at which moments it steps in. What events does it hook into?**

The Ory Agent Plugin for Claude Code includes six hooks, each running at a particular moment:

- PermissionRequest runs when Claude asks for permission.
- PreToolUse runs before a tool call.
- PostToolUse runs after a tool call.
- PostToolUseFailure runs after a tool call fails.
- SessionStart runs when a session starts.
- SessionEnd runs when a session ends.

Three of the six surround tool calls, two mark the start and end of a session, and one covers permission requests.